`client.beta.agents.archive` and `client.beta.environments.archive` are the two cleanup calls for the Chat SDK × Claude Managed Agents quickstart, run once the demo is no longer needed. Archiving is permanent. Archiving the agent also hides its sessions from the sidebar. The command reads both IDs from `.env` if that file exists:

```bash
node --env-file-if-exists=.env --input-type=module -e 'const client = new (await import("@anthropic-ai/sdk")).default();
await client.beta.agents.archive(process.env.CLAUDE_AGENT_ID);
await client.beta.environments.archive(process.env.CLAUDE_ENVIRONMENT_ID);'
```